Lena migrated a chatbot to a new Google Cloud project, changed its model and trimmed old messages in one release. Her logs blame only the organization for the removed thinking blocks, so she assumes the other two changes were harmless.

That conclusion is unsafe. In the beta Messages API (`POST /v1/messages`), the `input_transformations` array (header `anthropic-beta: thinking-binding-controls-2026-08-01`) reports each removed block as a `thinking_dropped` entry with a single `reason`. A block that would fail several binding checks reports only one, in this order of precedence:

1. `organization_binding_mismatch`
2. `end_user_binding_mismatch`
3. `model_binding_mismatch`
4. `prefix_binding_mismatch`

Because the organization reason ranks first, Lena's blocks might also fail the end-user, model or conversation-prefix check without that showing. She should treat the reported reason as the highest-ranking failure and not as the full list.